**Q: Fields returned by `get_alerts` in the TypeScript MCP weather tutorial?**

The `get_alerts` tool in the Model Context Protocol (MCP) weather server tutorial (TypeScript MCP SDK 2.0.0 or higher) declares an output schema, meaning a description of the data clients should expect. The schema is an object with one property, `alerts`. That property is an array of the active alerts, and it is empty when there are none. Every item has five string fields: `event`, `area`, `severity`, `description` and `instructions`.

```typescript
import * as z from "zod/v4";

const alertsOutputSchema = z.object({
  alerts: z
    .array(
      z.object({
        event: z.string().describe("The kind of weather event"),
        area: z.string().describe("The area the alert covers"),
        severity: z.string().describe("How severe the event is"),
        description: z.string().describe("What is happening"),
        instructions: z.string().describe("What people in the area should do"),
      }),
    )
    .describe("Active alerts, empty if there are none"),
});
```